**A billing check that the Claude API can't complete**

Sometimes the Claude API is unable to establish whether a linked customer can be billed. It then declines to serve the request and doesn't bill it. The same refusal reaches requests with no customer billing if your organization's billing settings can't be read. Retrying with backoff is the correct response, treating any `retry-after` header as the minimum wait. In Claude Platform linked billing (beta), this case has HTTP status 503 and the type `overloaded_error`.